**Worked Example: Auditing a Short Story Project**

This hypothetical case follows a writer through the Production Lens Audit, an exercise from Claude Academy's AI Fluency for Creative Work course. The findings belong to this imagined writer and would differ for another person or tool.

She starts with a real project, a short story she is writing, and divides it into the stages it actually has: outlining, drafting and revising. Beside each stage she records what it costs in Time, Effort and Resources, the three baseline costs of creative work. Drafting takes the most Time and Effort.

Next she considers one AI writing tool. In the drafting stage it cuts the hours she spends producing sentences. Her Effort does not vanish, though. She now has to say precisely what a scene should do, then read the output and judge whether it is good enough to keep.

Her notes match two points from the lesson. First, technology rarely just reduces constraints; it rearranges them. Second, AI moves effort from execution, the making itself, to direction. Direction rests on two abilities: knowing what you want and recognizing quality. In scenes where she has a clear intention, directing is quick. Where she is unsure what the scene is for, she spends long stretches comparing versions.

The audit finishes with an honest verdict: are the new and shifted costs smaller or larger than the savings? For the scenes she has planned well, she finds them smaller. For the unplanned ones, she finds them larger, and she records both results.